Users of a genealogy research site often tap Cancel on a helper agent after it has already finished. Most late taps did nothing at all, but a few produced a 400 error, which puzzled the developer.

The thread's state explains the difference in a Claude Managed Agents (beta) multiagent session, where each helper runs in its own thread. When `user.interrupt` targets a thread that is idle with `end_turn` or `budget_reached`, it is a no-op. When its `session_thread_id` names a terminated thread, the request returns a 400. The Cancel handler therefore needs to skip terminated threads or handle that error.

Two idle cases do respond to an interrupt: a child thread blocked on `requires_action` has its pending tool calls closed with error results, and a self-hosted session left `idle` by a failed work item has that work re-queued.